**Budgeting a skills verification run in the MCP Inspector**

A skills verification run in the MCP (Model Context Protocol) Inspector has a budget with two parts: the most skills and the most bytes read. A server file can hold these as `skillCatalogMaxSkills` and `skillCatalogMaxBytes`. To replace the file's values from the command line, use the CLI or TUI client, the only two that offer the options, and pass `--skill-catalog-max-skills <n>` for the skill count or `--skill-catalog-max-bytes <n>` for the byte limit.